A company that makes a legal drafting tool receives invoices from Anthropic for its Claude API usage and has never topped up a credit balance. Its developer is preparing an app that customers link their own organizations to, so that the tool's requests can be billed to those customers. She wants to know which publishing path she is on.

That app uses Linked billing, part of Claude Platform OAuth, which is in beta. Her company's arrangement is called invoiced billing: Anthropic invoices the organization for its API usage, and the organization doesn't buy prepaid credits. The term describes the organization that owns the app. It matters because such an app skips Anthropic's review at publishing, needs no proven domain or homepage, and saves later changes directly. It still begins in testing like any other Linked billing app.